**My plan for rotating the Inference hooks secret: admin rotates, I replace the old value on the server at the same moment, done. Any hole in that?**

There is one: you would reject legitimate requests for a short while. Rotating the signing secret is an immediate cutover, yet requests signed with the previous secret can keep arriving for roughly a minute after it, along with any that were already in flight. An AI security server (the HTTPS service that returns verdicts for your Claude Enterprise organization) that knows only the new secret fails those stragglers. During the switchover, have the server hold both secrets and accept a request whose `webhook-signature` matches either the old or the new one.